`urn:ietf:params:oauth:grant-type:jwt-bearer` belongs in the `grant_types_supported` metadata of any OAuth authorization server that accepts Claude Managed Agents workload authorization grants (agent-identity JWTs, in beta by request). The server must take RFC 7523 JWT bearer token requests without client authentication, because Anthropic sends neither a client ID nor a secret. It must also let you inspect the JWT's header and claims. Adding `urn:ietf:params:oauth:grant-profile:wag` to `authorization_grant_profiles_supported` advertises support and is optional.